Suppose a request to the Claude Messages API should tell the model the date through a system prompt. One way is to wrap the sentence in a text block, put that block in an array, and place the array at the top level of the body, next to `messages`. The field that holds it is `system`, as this request in the style of Anthropic's beta example shows.

```json
{
  "max_tokens": 1024,
  "messages": [{"content": "Hello, world", "role": "user"}],
  "model": "claude-opus-5-5",
  "system": [{"text": "Today's date is 2024-06-01.", "type": "text"}]
}
```